**Our firewall only allows outbound mail on 465. Where's the switch that makes self-hosted Claude Managed Agents send its alerts over that port?**

None of the email settings does that. A self-hosted Claude Managed Agents server has one way of connecting to an SMTP server, which is STARTTLS, and it refuses to start when `mail.port` (`CMA_MAIL__PORT`) is `465`. So the result of that value is worse than undelivered risk detection alerts: the server doesn't come up.

Ask for a firewall rule to a port where your SMTP server offers STARTTLS with a certificate that your server trusts. Leaving `mail.port` out gives you `587`. If STARTTLS is offered on a different port, set `mail.port` to that number in the settings file on Docker Compose or Kubernetes.